Suppose an application changes an earlier message and sends the history, thinking blocks included, to Claude Fable 5.2 or Claude Mythos 5.2. The Claude API answers with a 400 by default, since content preceding those blocks no longer matches. Only one setting avoids the rejection, and its price is the invalidated reasoning: the failed blocks are discarded under the reason `prefix_binding_mismatch`. That setting is `prefix_mismatch_behavior` with the value `"drop_block"`.